The two quickest of these four Claude models are also the two cheapest. Claude Haiku 5.5, priced from $0.10 input / $0.50 output per million tokens, is Fastest, and Claude Sonnet 5.6, at $2 / $10, is Fast. Behind them, Claude Opus 5.6 and Claude Fable 5.2 are Moderate. These labels are comparative latency ratings, relative to the current lineup, and a real request's timing shifts with thinking effort, prompt length, and output length.